**How to prepare for a review with the portfolio-monitoring skill**

The portfolio-monitoring skill in Anthropic's anthropics/financial-services repository gives Claude a four-step workflow: ingest the financial package, extract key performance indicators (KPIs) and analyze variances, flag and summarize, and analyze trends. The preparation below matches the inputs that the skill tells Claude to collect.

1. **Supply the financial package.** The skill accepts an Excel workbook, a PDF or a CSV file. From it, Claude is directed to pull revenue, EBITDA (earnings before interest, taxes, depreciation and amortization), cash balance, debt outstanding, capex (capital expenditure) and working capital.

2. **Include the figures to compare against.** Claude's instructions are to identify the reporting period and set it beside both the prior period and the budget or plan. If you leave out the budget or plan, the skill has Claude ask for it.

3. **Decide which KPIs matter for this company.** The skill tells Claude not to assume sector-specific measures and to ask you instead.

4. **Be ready to discuss operating data.** The operational KPIs that the skill lists are customer count and revenue per customer, employee headcount and revenue per employee, backlog or pipeline, and churn or retention rates. Claude is told either to ask you for these or to infer them from the data.

5. **Have the credit agreement terms available.** When covenant levels are not known, the skill instructs Claude to request those terms from you.